**Q: We have a small utility package with no license file at all. I figured `/oss-review` would assume it's permissive and let us ship. True?**

A: It won't. The `/oss-review` skill in Anthropic's claude-for-legal ip-legal plugin classifies a license-unknown dependency as "needs review," not permissive. In the skill's words, "An unclassified dependency should stop a ship decision, not slip through." The package is listed among the flags at the top of the memo, and anything license-unknown goes to an attorney before the dependency ships. The skill's reasoning is that under-classifying is a one-way door that can become a source-disclosure obligation or an injunction months later, while an attorney can narrow an over-flagged list in review.